The core Messages API (`/v1/messages`) on Claude Platform handles standard API calls for generating Claude responses. It is eligible for zero data retention (ZDR) under both Legacy ZDR and Enterprise Frontier Safeguards ZDR (EFS ZDR, in beta), and it is eligible for HIPAA readiness. Fine-grained tool streaming and the 1M token context window, both used through the same `/v1/messages` endpoint, carry identical eligibility: each is covered by ZDR and by HIPAA readiness.